The **Slack** row under **Assign access** on a Claude Tag connector's page stands for all of Slack. For a connector added from the **Claude's connectors** tab, this row holds the connector's first credential in its **Access** column. As a result, every workspace and channel has that credential, which is Claude's own login for the tool, until an admin restricts it. A second credential for the same service behaves differently and starts off everywhere.